A support lead asks why Claude uses a particular model in the #refunds channel when nobody remembers choosing it there. The engineer investigating needs the value that is in effect and the place where it was set.

She calls the beta Claude Tag List Slack Channels endpoint of the Claude API with `include_inherited=true`:

```bash
curl -G https://api.anthropic.com/v1/organizations/claude_tag/slack_channels \
    -H 'anthropic-version: 2026-10-21' \
    -H 'anthropic-beta: experimental-claude-tag-2026-10-21' \
    -H "Authorization: Bearer $ANTHROPIC_API_KEY" \
    -d 'slack_workspace_id=T0123ABCD' \
    -d 'include_inherited=true'
```

Each channel's `settings` then holds what applies in that channel once the settings levels above it are taken into account, and every member of `sources` names the level a value comes from. Reading `sources.model` answers the lead's question. Her code should handle a 503, because with this flag the request fails rather than resolve against a settings level that could not be read.